**YouTrack plugin for Claude: project, user and group tools**

The YouTrack plugin in the Claude marketplace, which connects Claude to YouTrack, lists six tools for looking up projects, users and groups:

- Projects: `find_projects`, `get_project`
- Users: `find_user`, `get_current_user`
- Groups: `find_user_groups`, `get_user_group_members`

Each pair has one tool whose name starts with `find_` and one whose name starts with `get_`. They sit alongside the plugin's tools for issues, time logging and knowledge base articles.